`"between_tools"` is a thinking type of Claude Sonnet 5.5 that rejects `block_binding`, the Claude Messages API beta object (header `thinking-binding-controls-2026-08-01`) used to enforce the preserved-thinking check. That check drops or refuses replayed `thinking` blocks whose earlier conversation was edited. Measuring drops on a captured `between_tools` request therefore means replaying it with the type set to `adaptive`. The rewrite has no effect on the check's verdict.